HTML was the format chosen as the starting point for interfaces sent by Model Context Protocol servers, with other formats left for future extensions. In the initial MCP Apps specification, proposed in SEP-1865 on 2025-11-21 and since preserved as a record of the accepted design, such HTML UI resources are identified by the content type `text/html;profile=mcp-app`.